`docker compose up --build -d`, run in the new Compose directory, returns a self-hosted Claude Managed Agents deployment to the new release partway through a Docker Compose restore. Run `docker compose down` in the old Compose directory first. This way back is open until you swap the databases, the step that gives the restored database the current database's name.